**Limiting which hooks run in Claude Code**

An administrator may want control over the hooks that execute on an organization's machines, including hooks that arrive inside plugins. Under the managed setting for this purpose, a user turning on a plugin by their own choice doesn't make that plugin's hooks trusted. The key to set in Claude Code's managed settings is `allowManagedHooksOnly`.